**We're adding the Files API to a self-hosted Claude Managed Agents setup that already has 4 vCPUs and 8 GiB per server for heavy workflows. I assumed CPU and memory both need a bump. True?**

Only memory changes. The Files API adds 1 GiB to the recommendation, so each server goes from 8 GiB to 9 GiB. The CPU recommendation remains 4 vCPUs.

These amounts are for servers under heavy dynamic workflow load, meaning that runs often approach 128 workflow agents at once, the per-server maximum with the default `scheduler.max_concurrent_turns`. Dynamic workflows, in which an agent writes a script that starts many agents, are in beta. On Kubernetes, raise `limits.memory` under `server.resources` in the server values file and leave `requests.cpu` alone. On Docker Compose, size the host for the extra 1 GiB.